Picture a refused Claude response that ends with some text followed by a client tool call that never received a result. To continue it on a fallback model with a fallback credit token (beta), first drop every client `tool_use` block without a `tool_result`. Next, drop any `fallback` block from an earlier server-side fallback, or send the `server-side-fallback` beta that it needs. Trimming comes last: if the final remaining block is `text`, cut its trailing whitespace. The result is the `content` to send back.